Priya manages a small team that builds connectors between AI assistants and her company's internal tools. At a planning meeting, her director asks whether the standard those connectors follow has changed recently, and what is different.

She can point to Anthropic's Claude changelog entry dated July 28, 2026. It announced that the fifth spec release of the Model Context Protocol (MCP) was live, and it named three changes. The first is a stateless core, which moves MCP to a request/response model so that servers can run on serverless and edge infrastructure. The second is a versioned extensions framework, under which MCP Apps and Tasks now ship. The third is hardened authorization, aligned with production OAuth 2.0 and OIDC deployments. The same entry said that support was rolling out across Claude products.